**Naming and aging: two properties of every Claude model**

A developer who builds on Claude Platform needs two kinds of knowledge about a model. One is how to name it in a request, and the other is where it stands in its life. Anthropic documents these on two separate pages, and each page answers its own question.

Naming is the subject of "Model IDs and versioning" (https://platform.claude.com/docs/en/about-claude/models/model-ids-and-versions). It explains how model IDs, aliases and pinned snapshots work, so it is the page to read when those three terms seem interchangeable. Claude Fable 5 shows that naming deserves attention, because its ID depends on the platform:

| Platform | Claude Fable 5 model ID |
| :---- | :---- |
| Claude API | `claude-fable-5` |
| Amazon Bedrock | `anthropic.claude-fable-5` |
| Amazon Bedrock (bedrock-runtime) | `global.anthropic.claude-fable-5` |
| Microsoft Foundry | `claude-fable-5` |

Aging is the subject of "Model deprecations" (https://platform.claude.com/docs/en/about-claude/model-deprecations). For every Claude model it records the lifecycle status and the retirement commitments, which concern when a model may be retired. Claude Fable 5 is covered there like any other model. It was released on June 9, 2026, its status is "Active (legacy)", and its retirement will come no sooner than June 9, 2027. The model is still available, and Anthropic suggests considering a migration to Claude Fable 5.2, the current Fable model.

*Exercise.* Choose the page for each question.

1. How does an alias differ from a pinned snapshot?
2. What retirement commitment applies to Claude Fable 5?
3. Is a given Claude model marked as legacy?

*Answers.* Question 1 belongs to "Model IDs and versioning". Questions 2 and 3 belong to "Model deprecations".